Indie filmmakers upload a scene, and a production tool using `claude-opus-5-6` returns props, cast and locations as JSON. Crowded scenes come back missing their last lines, so the developer wrote a routine that appends closing braces until the text parses.

That patch hides lost data. With structured outputs on the Claude API, truncated JSON is fixed by retrying with a higher `max_tokens`. Size it at roughly twice the output you expect, and count thinking in that estimate. Thinking tokens count toward the limit, and thinking is on by default for many models. Output that the response doesn't return can count toward the limit as well, so measuring the visible JSON understates the need.

If a busy scene is expected to take about 3,000 tokens of thinking and JSON together, set `max_tokens` to about 6,000. Then parse only when `stop_reason` is `end_turn`.